**Q: I noticed the Zoom plugin's webhooks skill ships a RUNBOOK.md. Does that mean an agent skill has to include one?**

No. The file is skills/webhooks/RUNBOOK.md in the Zoom plugin, which lives in the partner-built folder of Anthropic's knowledge-work-plugins GitHub repository. Its title is "Webhooks 5-Minute Preflight Runbook", and it states that it is "an operational convention (recommended), not a required skill file." The standard entrypoint for an agent skill is `SKILL.md`, which the runbook also describes as a navigation convention for larger skill docs. The runbook has a narrower job: you go through it before deep debugging so that common Zoom webhook failures get caught quickly.